**Full-text issue search in Linear's GraphQL API**

*Q: I see both `searchIssues` and `issueSearch` in Linear. What's the difference?*

They do the same kind of job, and `issueSearch` is the older field. The linear-api skill's reference in the anthropics/claude-tag-plugins repository lists `searchIssues` as the full-text search for issues and describes `issueSearch` as an "Older search field, same idea." Their arguments differ. The search text goes in `term` for `searchIssues` and in `query` for `issueSearch`. Both take `first` and `after` for paging, and `searchIssues` is also listed with `filter` and `includeComments`.

```
searchIssues(term, first, after, filter, includeComments)
issueSearch(query, first, after)
```